**Q: Steps for editing an existing .docx with the claude-agent-sdk-demos docx skill?**

Claude first reads the skill's reference file `ooxml.md` completely, and three steps follow. It unpacks the Word file into a directory:

```bash
python ooxml/scripts/unpack.py <office_file> <output_directory>
```

Next, it creates and runs a Python script that makes the changes using the Document library, the skill's Python library for OOXML manipulation, described in the "Document Library" section of `ooxml.md`. Finally, it packs the directory into the final document:

```bash
python ooxml/scripts/pack.py <input_directory> <office_file>
```

The argument order is reversed between the two scripts: `unpack.py` takes the file and then the directory, while `pack.py` takes the directory and then the file.